**Q: With `--load-rate` in the MCP Inspector, I figured that if the server stalls, the tester fires a burst afterwards to catch up. Right?**

It doesn't. Under `--load-rate`, call starts follow an even `1/rate` grid. When a slot comes up and every worker is busy, that slot is dropped and never made up, so no burst follows a stall.

The summary shows the effect through `plannedStarts`, `droppedSlots` and `achievedRate`, three fields that appear only when `--load-rate` is set:

```bash
mcp-inspector --cli <server> --method tools/call --tool-name search \
  --tool-arg query=mcp --load --load-requests 500 --load-rate 50
```

Rates in the high hundreds per second and above are reached only approximately.